`BetaManagedAgentsFileResourceParams` mounts an uploaded file into a Managed Agents (beta) session in the Anthropic C# SDK. Its `FileID` is the ID of a file uploaded through the Files API, and the object goes in the `Resources` list when the session is created. Below, `meta` holds the result of that upload.

```csharp
var session = await client.Beta.Sessions.Create(new()
{
    Agent = agent.ID,
    EnvironmentID = environment.ID,
    Resources = [new BetaManagedAgentsFileResourceParams { FileID = meta.ID }],
});
```